To keep a record of what Anthropic does with your key in Azure Key Vault, the vault has to log those key operations. That record depends on a diagnostic setting on the vault that covers the `AuditEvent` log category. Checking for it is one of the Azure steps that come before creating a key for Claude's customer-managed encryption keys (CMEK) feature, on either Claude Platform or Claude Enterprise.